# How to route a Claude apps gateway to Claude Models on Google Cloud (Anthropic managed)

Claude Models on Google Cloud (Anthropic managed) is the Claude API as operated by Anthropic, which you reach through a Google Cloud project of your own. A Claude apps gateway is configured by one YAML file, conventionally `gateway.yaml`, whose `upstreams` section says where inference goes. The provider name for this service is `anthropicGoogleCloud`.

**Prepare three things first**

1. Upgrade the gateway replicas to Claude Code v2.1.307 or later.
2. Set up the service in a Google Cloud project.
3. On that project, grant `roles/claude.user` to the identity that the gateway's Google credentials resolve to.

**Collect two identifiers**

The upstream requires both of these fields:

- `project_id` is the ID of the project in which you set up the service.
- `workspace_id` is an ID that begins with `wrkspc_`, which you find in the Claude Console.

**Add the upstream**

```yaml
upstreams:
  - provider: anthropicGoogleCloud
    project_id: example-prod
    workspace_id: wrkspc_01ABCDEFGHIJKLMN
    auth: {}
```

**Choose how the gateway authenticates**

The `auth` block holds Google credentials and not an API key. Left empty, as above, it uses Application Default Credentials. The alternative is to give it the path to a service account key file:

```yaml
    auth: { service_account_json: /secrets/sa.json }
```

Whichever form you pick, the identity behind it is the one that needs the role from step 3.

**Start the gateway**

The file is read once, at startup, so the new upstream takes effect when you run `claude gateway --config /path/to/gateway.yaml`.